**Our finance team wants to know how many CCUs to buy up front before we launch Claude on Microsoft Foundry. Is there a minimum pack, and what happens when the balance hits zero?**

There is nothing to buy in advance. Claude Consumption Units (CCUs) are the unit in which Claude usage on Microsoft Foundry is denominated, and they are not prepaid credits. No CCU balance exists to top up or run down, and no CCU commitment applies. Tell finance to expect usage-based charges instead: consumption is metered hourly and invoiced monthly in arrears on your Azure bill, through the Azure Marketplace.